At a mobile game studio, the procedures that tell Claude how to write patch notes travel as zip attachments in chat, with names ending in "final" and "final2". Nobody can see what changed between copies, who approved an edit, or how to get last month's wording back.

These procedures are Agent Skills, and the recommended home for Skill directories on Claude Platform is Git. A Skill is a directory containing `SKILL.md` and any bundled files, so it maps naturally to a Git-tracked folder with no restructuring.

Moving the patch-notes Skill into a repository answers each of the studio's three complaints. Git's history tracking shows what changed. Pull requests give every edit a code review. Rollback capability lets the team restore an earlier state of the directory. The developer commits one folder per Skill and routes later changes through pull requests.